**Registering a Claude Tag gateway that isn't online yet**

A gateway row showing **Skipped** instead of **Passed** in Claude Tag's **Gateways** table means an admin connected it without running the connection check, and **Details** holds the explanation they wrote. This route exists for the case where the gateway, the service in front of your internal systems, isn't reachable from the internet so far. The admin types the explanation into **Reason for skipping** and finishes with **Connect without the check**. Both belong to the dialog option named **Skip the check**.